Agents, sessions and session files can outlast a shutdown of self-hosted Claude Managed Agents on Docker Compose, the single-machine stack for development. The normal stop procedure deletes the containers and does not touch the database or the volumes where sessions' files are stored. That makes it the right choice for pausing work at the end of the day. The command, issued from the terminal used for Compose and without a `-v` flag, is `docker compose down --remove-orphans`.